Priya runs marketing for a small bakery chain. Over a few months she added several Claude plugins, which are packages of skills, MCP connectors, commands and agents, and she has lost track of what's on her account. She keeps scrolling back through old chats to work out which ones she has.

The place she wants is the "your plugins" list at claude.ai/customize/plugins/yours. It also opens from **Settings > Plugins**, or from **Customize > Plugins** if her sidebar shows **Customize**. From that list she can turn a plugin off, remove it, update it, or disconnect its connectors. Any plugins that other people share with her show up in the same list, so one visit gives her both what she installed and what colleagues passed along.